Three jobs are covered by the Models API in the Claude API: querying which models are available, validating a model ID, and resolving a model alias to its canonical model ID. December 17, 2024, was the date on which it became available without a beta header, together with several other features such as the Message Batches API and prompt caching.